**Leaving iOS or Android store billing for Claude**

A Claude user who no longer wants to pay through the iOS or Android App Store needs to cancel that subscription and wait for the current term to finish before signing up again. Timing matters, since resubscribing happens after the existing subscription term has ended. Canceling and then resubscribing in this order is how an App Store subscriber moves to a direct Claude subscription.